`Anthropic::Model` is a namespace in the Anthropic SDK for Ruby that holds model constants, such as `Anthropic::Model::CLAUDE_OPUS_5_6`. A constant from it can be given as the `model` argument of `messages.create`, the client method that sends a message to Claude through the Claude API.

```ruby
anthropic = Anthropic::Client.new

message = anthropic.messages.create(
  max_tokens: 1024,
  messages: [{role: "user", content: "Hello, Claude"}],
  model: Anthropic::Model::CLAUDE_OPUS_5_6
)
```